Tomasz administers the build machines for a logistics company. A development team has asked him to prepare an environment for a new Go tool that will talk to Claude, and the shared build image still carries a Go 1.23 toolchain installed long ago. He needs to know whether that image can be reused or has to be upgraded first.

The team's tool depends on the Anthropic SDK for Go, the library that connects Go applications to the Claude API. Its stated requirement is Go 1.25+, meaning version 1.25 or any later release. Go 1.23 is below that minimum, so Tomasz should move the build image to Go 1.25 or newer before the team adds the SDK. The same minimum applies on the developers' laptops and anywhere else that code importing `github.com/anthropics/anthropic-sdk-go/v2` is compiled.